The Compliance API gives back richer data than inference hooks do. Organization settings and full non-text files are two examples of what it can return; both come from endpoints that cover Claude Enterprise organizations and require a Compliance Access Key with the relevant scope. Inference hooks serve another purpose, passing each governed prompt to your organization's AI security server before inference so it can be denied in real time. The Compliance API's richer records arrive after the fact.